**The detection script**

The detection script in the monitoring loop of Claude Academy's AI-native SDLC playbook watches production and invokes Claude when a control band, the range around a metric's normal level, is breached. It typically computes the mean and standard deviation over a rolling window and adds Western Electric or similar rules, so the bands catch slow drift as well as spikes. The script is version controlled and unit tested. Detection stays entirely deterministic, with no model involved.